Marisol leads a small backend team, and her director has asked why other engineering groups pick a particular AI model for software that real customers depend on. She missed any live sessions on the topic and wants something she can watch on her own schedule. Anthropic and Lovable offer an on-demand webinar titled "Building for production ready use-cases: How Lovable scales with Claude." Anthropic's page describes it as a technical deep dive showing why leading engineering teams are choosing Claude for production environments, meaning systems that run live for users. Because it is on demand, Marisol can watch it whenever she has time. It is listed at https://claude.com/resources/webinars/production-ready-use-cases-lovable, and its featured speakers are Anisha Bhalla (GTM, Anthropic), Alexandre Pesant (AI Lead, Lovable) and Prithvi Rajasekaran (Applied AI, Anthropic).